**My `.claude` directory finally works the way I want. How much do I have to rewrite to turn it into a Claude Code plugin?**

Nothing needs rewriting. Copy the pieces into the plugin's own folder in this layout:

```text
svg-splitter-review/
├── .claude-plugin/plugin.json
├── skills/<skill-name>/SKILL.md
├── agents/<agent-name>.md
├── hooks/hooks.json
└── .mcp.json
```

Claude Code discovers the components by directory convention, and the manifest at `.claude-plugin/plugin.json` is optional. Hooks are the one piece taken out of `settings.json`: copy the `hooks` object into `hooks/hooks.json`. When the plugin works, delete the originals from `.claude` and remove that object from `settings.json`, since each hook runs twice until you do.